When a Claude Team or Enterprise organization wants the sample skill that drafts clinical trial protocols, an organization owner uploads its zip file after reviewing it and turning on skills and code execution. The upload starts from the add button at the top of the organization's skills and plugins. Using that button with the `clinical-trial-protocol-skill` file adds the Clinical Trial Protocol Draft Generation skill.